**Q: Twelve months seems short to me. Didn't the MCP maintainers consider a longer commitment?**

They were reluctant to make one. SEP-2596, the Model Context Protocol feature lifecycle policy created 2026-04-17, reports that the NYC maintainer meeting of March 31, 2026 floated a "one year supported plus one year deprecation" model. The meeting recorded unwillingness to commit to longer windows given how quickly the agentic space is moving, and the same discussion flagged even that model as a possible burden on SDK maintainers. SEP-2596 kept a twelve-month floor anyway, on the grounds that removal is permissive and not automatic: a feature can stay Deprecated as long as the ecosystem needs it.